`stop_reason` is the first field to check on a Claude API on-demand compaction response (beta `compact-2026-09-04`). A summary exists only when the summarization call ends normally with text and no tool call. Otherwise you get a 200 with empty `content` and the stop reason that call ended with. The call is still billed and reported in `usage.iterations`, with zero usage when no call could be made. You can always continue without a summary and compact later. In Python:

```python
if summary.stop_reason == "compaction":
    history = [{"role": "assistant", "content": summary.content}]
```